Worried about errors and wasted spend, the developer of a genealogy research assistant wrote a filter that strips reasoning out of the history whenever a chat changes models. The app moves between Claude Fable 5.2 and Claude Fable 5.1, sometimes several times in a session.

The filter is unnecessary. When switching models to or from Claude Fable 5.2 and back, the right approach is to keep sending the whole conversation. The Claude API looks at the thinking blocks, the parts of earlier responses that hold reasoning, and drops those that the current model can't read. It doesn't bill the dropped blocks, and the request succeeds.

Both of her worries are covered: a turn on Claude Fable 5.1 doesn't fail because of Claude Fable 5.2's blocks, and she isn't charged for them. She deletes the filter and resends each assistant turn as it was returned.